One move at a time is the rule for a museum's robot-arm exhibit, so its developer wants each Claude reply to request no more than one action. The team is weighing the Messages API against Managed Agents.

The two differ on parallel tool use, meaning several tool calls in one response. In Managed Agents, where it is in beta, it is always on. In the Messages API it is on by default and can be turned off by setting `disable_parallel_tool_use: true` inside `tool_choice`, not at the top level. In a Python SDK `client.messages.create` call:

```python
tool_choice={"type": "auto", "disable_parallel_tool_use": True},
```

With type `auto`, Claude calls at most one tool per response and can still answer in plain text. With `any` or `tool`, it calls exactly one, but models without forced tool use return a 400 error for those types. The exhibit therefore fits the Messages API.